**How do I tell Claude that a memory operation failed?**

*I already built a handler for the text editor tool. Does the memory tool need a different format for failures?*

Your experience carries over, since the memory tool's error-handling patterns are similar to the text editor tool's. Reply with the usual `tool_result` block, the block that returns a tool's output to Claude. Mark it as a failure by setting `is_error` to `true`, and place the message text in `content`:

```json
{
  "type": "tool_result",
  "tool_use_id": "toolu_01C4D5E6F7G8H9I0J1K2L3M4",
  "content": "Error: The path /memories/notes.txt does not exist",
  "is_error": true
}
```

Each memory command has its own error messages. A `rename` onto an existing file, for example, returns `"Error: The destination {new_path} already exists"` in `content`.